Zoom BYOS (Bring Your Own Storage) is available for Video SDK only, according to the BYOS guide in the Zoom plugin for Claude. Zoom writes to the customer's S3 bucket directly, during the recording. The customer supplies just a bucket and credentials, and bears no bandwidth cost. The guide contrasts this with the Recording Download Pipeline used for Zoom Meetings, which starts only after a recording completes: the customer downloads from Zoom and uploads to S3, runs a webhook server plus download code, and pays for the download.